**Q: My tutoring app on the Claude API moves from lesson to quiz partway through a chat. Must I rewrite the system prompt and lose the cache?**

There is an append-only form that keeps the cached prefix. Leave the top-level `system` as it is, and add a mid-conversation system message: a message with `role: "system"` appended inside `messages`. Your quiz rules arrive after the existing content, so the prefix that the prompt cache matches stays intact. Editing `system` itself would restart the cache.

For text that should not persist, such as a note that matters for one question, use a turn-scoped reminder (`clear_at`).

Availability of both forms depends on the model, so confirm that the model you call supports them before building on either.